"Claude Code for Data Engineering", Anthropic's on-demand webinar on claude.com, teaches how to create automated review bots with Claude. The bots encode known pain points, that is, problems a team is already aware of. The stated aim is that violations are caught at PR time, where PR stands for pull request, the stage at which a proposed code change is reviewed.